**An organization-level control over member feedback**

Whether the members of a Claude Team or Enterprise organization can submit thumbs up / thumbs down feedback to Anthropic depends on a choice made for the organization. The Primary Owner or an Owner makes that choice, and it determines the members' ability to send those ratings. The setting that holds this organization-level choice is "Rate chats", changed with a toggle.